A team that calls Claude Sonnet 5.5 through Converse on bedrock-runtime can't have Claude continue while a long test run is still pending. The model is supported, but the calling route isn't: the team would need InvokeModel. A deployment in AWS GovCloud is excluded whichever route it uses. These are the conditions for async tools on Amazon Bedrock (bedrock-runtime), the feature in which a `tool_result` block with `status: "running"` holds a call open until its outcome is ready.